`autoAllowBashIfSandboxed` must stay out of the managed settings of a server that runs every session for a third-party Claude Desktop deployment, where the server is not an SSH host and no session runs on the device. If the key is present there, the server refuses to start sessions. It is also unnecessary: Claude Desktop v5.11492.5 (2026-11-13), which made sandboxed shell commands ask first elsewhere, changed nothing about shell prompts in such a deployment, because the server runs its own Claude Code and not the app's.